On a freshly set-up laptop, Elena clones her team's Rust chatbot and runs it. It connects, lists the server's tools and then quits without ever offering a chat prompt. She suspects a missing settings file.

The program is the client from the Rust version of the Model Context Protocol (MCP) "Build an MCP client" tutorial, and its `.env` file is optional. When the file is missing, the client reads `ANTHROPIC_API_KEY` from the environment. When that key is unset or empty, the client connects, prints the server's tools and exits with instructions for setting the key, which is what Elena saw.

Either fix works. She can export the key:

```bash
export ANTHROPIC_API_KEY=your-api-key-here
```

Or she can create a `.env` in the directory where the client runs, containing:

```text
ANTHROPIC_API_KEY=your-api-key-goes-here
```